**Q: Before I send a conversation from Claude Fable 5.2 back to Claude Fable 5.1, should my code strip out the thinking blocks so the call doesn't fail?**

A: Leave them in. Claude Fable 5.1 can't read the thinking blocks (the reasoning content) that Claude Fable 5.2 added, but that mismatch doesn't produce an error. The Claude API removes the unreadable blocks itself, doesn't bill you for them, and completes the request. The right practice when you switch models and back is to keep sending the whole conversation. Be aware that the loss is silent by default: the turns on Claude Fable 5.1 run without the reasoning from Claude Fable 5.2. Adding the `thinking-binding-controls-2026-08-01` beta header makes the response list each dropped block in `input_transformations`.